Teams that had already tuned caching block by block in their Messages API requests did not have to give that up on February 19, 2026. Block-level cache control stayed usable for fine-grained optimization, and the feature launched that day was built to operate together with it. That feature needed only one `cache_control` field in the request body and advanced the cache point as a conversation grew. It was called automatic caching, and the platforms listed for it at release were Microsoft Foundry and the Claude API.